Valuing a business whose results rise and fall with the economy calls for four adjustments in a discounted cash flow (DCF) model: project across the economic cycle, set margins at a normalized mid-cycle level, look at trough and peak scenarios, and adjust beta (a cost of equity input) for cyclicality. Anthropic lists these under "Cyclical Companies" in the dcf-model skill of its anthropics/financial-services repository.